# Questions about missing classifier answers in Claude Approvals

Claude Approvals is a check on GitHub pull requests that reports whose approval is still needed. A policy file can name classifiers, which Approvals runs for a pull request. A custom classifier is written `repo/<name>` and defined in `.claude/classifiers/<name>/def.yml`.

**How do I find out why a classifier didn't answer?**
Claude's comment on the pull request has a part called **Classifier results**. Open it to see each run's state along with the reason for any missing answer. The title of the **Claude Approvals** check is the next thing to read.

**The run reached its budget. Can I give it more?**
Yes, when there is room. `time` and `cost` each have a maximum, and you can raise one that is below its maximum. The other option is to split the pull request, which is what remains when neither value can go higher.

**My diff is large, and the run had more to read than one run can handle. What should I do?**
Try a smaller pull request. Raising `time` or `cost` is the remedy for a run that reached its budget, which is a separate reason.

**The check says "A classifier's definition cannot be used". Which copy is wrong?**
The definition on the default branch is the one to fix. A pull request that changes that definition displays why Approvals refuses it, so the pull request with your fix is also where you read the reason.